**Whether a new workspace is covered**

A newly created Claude API workspace is covered by some telemetry destinations (OpenTelemetry endpoints registered for the organization) and not by others. A destination that covers everything except a list picks it up until someone puts it on that list; this is type `exclude`. One that covers only listed workspaces leaves it out while it is unlisted; this is `include`. One with no list takes in every workspace, whether default, archived or future; this is `all`. The type is read from the destination's `workspaces` field.